Organization settings > Capabilities > Claude mobile apps is where the mobile access setting for Claude Team and Enterprise plans is found. It controls access to an organization from mobile, and it stayed in this location when its coverage was extended on Dec 9, 2026. Its current limitations are listed in the Help Center.